`multiagent.multiagent_20261001.workflows.enabled.predefined_agents` lists the predefined agents that a workflow run's plan can use. It is an optional list attribute of `anthropic_beta_agent`, the Anthropic Terraform provider's resource for a Claude Managed Agents agent. The list takes at most 20 entries and defaults to null. Both null and an empty list mean that there are no predefined agents. The example gives plans one agent, `reviewer`, which is another `anthropic_beta_agent` resource.

```terraform
multiagent = {
  multiagent_20261001 = {
    workflows = {
      enabled = {
        predefined_agents = [{ agent = { id = anthropic_beta_agent.reviewer.id } }]
      }
    }
  }
}
```